Gmail attachment support in Claude runs through the Gmail connector, which lets Claude download a file attached to one of the user's emails, such as a PDF or Office file, and work with it. The plans on which this works are Pro, Max, Ultra, Team, and Enterprise. On any plan, opening attachments is unavailable where an organization blocks reading email or makes it need approval, and it is not offered in every organization.